**Every tool runner example I've seen returns a string. Are tool results text-only?**

They aren't limited to text. With the tool runner, the beta helper in Anthropic's SDKs that runs tools when Claude calls them, a tool returns its result either as a string or as content blocks. Those blocks can be text, image or document blocks, which means a tool can return multimodal results. A screenshot tool, for example, could hand back an image block.

Which return form is available depends on the tool signature of the SDK you use, so look at your language's helper before designing around it. In the string case, the returned string becomes a single text content block, and structured data such as a JSON object or a number has to be encoded as a string first.